**Q: When an agent session edits a memory, is the previous text stored on the memory object itself, or somewhere else?**

It is stored at the level of the memory store. In Claude Managed Agents (beta), a memory store holds the information that an agent carries from one session to the next, and every mutation to a memory in it produces a memory version: an immutable record whose ID begins with `memver_`. The store owns those versions, and the individual memory doesn't. That ownership lets the audit trail cover memories that no longer exist, because deleting a memory leaves its versions in place. Versions aren't permanent, though. Each one is kept for 30 days after it's written, and only a live memory's recent versions are always kept beyond that.